An organization that wants one open-source product to both issue and accept Identity Assertion JWT Authorization Grants (ID-JAGs) for MCP Enterprise-Managed Authorization needs two mechanisms. Token exchange produces the ID-JAG for the MCP client, and the JWT bearer grant takes that ID-JAG back in return for an access token. ZTS handles both of them, and ZTS is a component of Athenz. For issuing and for accepting alike, Athenz is listed as Available.